**Q: How sensitive is Claude Fable 5.2 to effort on coding? I'd like to avoid paying for `high` if I can.**

In Anthropic's measurement, cost moved far more than the score did. The test covered 463 of the 478 problems in its SWE-bench Pro subset, those whose reference solutions also pass with no network access. At `high`, the default on the Messages API, Claude Fable 5.2 solved 96.3% for $1.39 USD per solved task. At `low` it solved 94.6% for $0.39 USD.

For a baseline, Claude Fable 5.1 at its default effort solved 92.4% of the same 463 problems for $1.17 USD per solved task. Fable 5.2 at `low` therefore solved more tasks than the older model's default for about a third of the cost.